**A colleague told me that of Zoom's classic meeting summary scopes, only the master one can delete a summary. Is she right?**

She is. The Zoom plugin for Claude (`partner-built/zoom-plugin` in `anthropics/knowledge-work-plugins`) has a classic OAuth scopes reference that lists three `meeting_summary` scopes, and Delete a meeting or webinar summary appears under just one, `meeting_summary:master`. That scope is described as "View and manage sub account's user meeting summaries". Its three associated APIs are Get a meeting or webinar summary, List an account's meeting or webinar summaries, and Delete a meeting or webinar summary. The other two stop short of deletion: `meeting_summary:read` covers getting a summary, and `meeting_summary:read:admin` covers getting and listing.